**Where to learn the basics of calling Claude**

Getting an API key and making a first request to Claude are taught together on Claude Academy, alongside an opening lesson on accessing the API. The same set of lessons moves on to multi-turn conversations, system prompts, temperature, streaming responses and structured data. All of these fundamentals belong to the module "Accessing Claude with the API," which opens the course "Building with the Claude API."